Knowing that an application runs on AWS or Google Cloud is not enough to tell whether Anthropic SDK OpenTelemetry tracing is listed for Managed Agents; the specific offering decides it. Every offering on the two clouds supports tracing of Messages API requests. For Managed Agents as well, the AWS choice is Claude Platform on AWS, not Amazon Bedrock or Amazon Bedrock (bedrock-runtime). On Google Cloud the choice is Claude Models on Google Cloud (Anthropic managed), not the Google managed one.